Custom Connectors in Claude each connect to a remote MCP server, an internet-hosted Model Context Protocol server that supplies tools, prompts and resources. Because Claude can hold connections to multiple remote servers at once, the list of connectors can grow. The recommended practice for a user with several of them is to organize the connectors by purpose or by project, which maintains clarity about what each connection is for.